**When the target service account must belong to the workspace**

Whether Anthropic requires a service account to be a member of the workspace its federated token is scoped to depends on how the federation rule (the rule binding an external OIDC identity to Anthropic) was enabled. A rule with nothing but the legacy `workspace_id` binding skips the check. The default workspace needs no explicit step, since the service account is implicitly a member of it. For any other workspace, membership is required when the rule is enabled via `workspace_ids` or `applies_to_all_workspaces`.